**Q: I maintain an MCP server and want to propose how clients should locate its Server Card. I assumed the Server Card group only handles the file format. Is discovery someone else's job?**

Discovery is in scope for the MCP Server Card Working Group, so your proposal fits there. Format work is only one part of its remit. The group's scope covers SEPs (Model Context Protocol specification proposals) or extensions that define what a Server Card is and its document format. It also covers specifying how a Server Card document is discovered, with a well-known URL and resource-based discovery named as examples rather than a closed list. Documentation is included too: specification sections and guidance for people authoring Server Cards and for those consuming them.